**Continue with Claude: the pages a new user sees**

**Continue with Claude** is the choice in Claude's connector sign-in dialog box (beta) that uses the person's Claude account. A new user who picks it while adding an MCP connector passes through three pages in this order:

1. Claude's approval page, listing the OAuth app's name and the details the app asks for.
2. The developer's sign-up steps, which include the privacy policy and terms.
3. The developer's permission screen, where the person lets Claude access their account with the developer.

Afterward the person is back in Claude with the connector connected.